**Alpha conserving plan (NIH/FDA clinical protocol template)**

An alpha conserving plan affects how an endpoint is classified under the NIH/FDA clinical protocol template in Anthropic's anthropics/healthcare clinical-trial-protocol skill. Directly below the Objectives and Endpoints table in Section 3, which sorts endpoints into Primary, Secondary and Tertiary/Exploratory tiers, the template states: "Endpoints that are not listed in an alpha conserving plan will be considered exploratory."